A two-person agency has been hired to build a booking system for a chain of yoga studios. Lena, the lead developer, has an empty repository and a list of needs: a starter project, a design in which services react to events, separate staging and production setups, and automated releases.

Each item matches something the AWS Serverless plugin in the Claude plugin marketplace supports. For the starter project, it does scaffolding with SAM CLI and CDK, two tools for defining AWS projects. For services that react to events, it supports event-driven architecture design. Staging and production fall under its multi-environment deployments, and automated releases are covered by CI/CD pipeline setup. Lena can bring these requests to Claude from her editor once AWS Serverless is installed, provided she has AWS CLI credentials and SAM CLI in place.